**Q: How do I edit my Compliance Access Key to add one more scope? I'd rather not rotate it.**

You can't edit it. The scopes of a Compliance Access Key (`sk-ant-api01-...`, a key for the Compliance API) are fixed when the key is created and are immutable afterward. Adding a scope means creating a new key that includes it.

Suppose your key holds only `read:compliance_user_data` and you call `GET /v1/compliance/activities`. The 403 `permission_error` lists `read:compliance_activities` among the accepted scopes. To fix it with a Compliance Access Key, create a new one with that scope selected, switch your integration to it, and resend the request. Retrying with the original key returns the same 403.